Requests to set up environments and skills began failing for a translation agency right after its agent server went back to release 0.17. The agency's client code is unchanged, and it sends this header on all calls:

```bash
-H "anthropic-beta: managed-agents-2026-04-01,self-hosted-2026-12-01"
```

The second value is the problem. On self-hosted Claude Managed Agents, a 0.17 or earlier release refuses the `self-hosted-2026-12-01` beta on environment and skill requests. When rolling back to such a release, clients have to stop sending that beta.

Little is lost by dropping it. In setting up workload authorization grants (WAG), the beta feature that gets each agent an OAuth access token for a protected MCP server, only the request that adds a `wag` credential to a vault needs `self-hosted-2026-12-01`. A 0.17 or earlier release lacks grants, so that request has no use there.